**Renaming the plugin "to be safe"**

An esports league's first attempt to publish a match-recap plugin got no response. The developer plans to try again under the name `match-recap-2` so that nothing collides.

That would discard the evidence. With the Plugins API on Claude Platform, the way to test a failed Create a plugin call is to send the same create again. A marketplace normally holds only one plugin with a given name, so the server's reply reveals whether the name is now occupied.

A success means that the first attempt almost certainly stored nothing, and the developer continues with the new response. A `409 plugin_name_taken` means that a plugin has the name. It may or may not be his, so he gets the plugin in `details.plugin_id`, when that field is present, and checks `created_by` and `created_at`. Other responses are handled like any failed upload.